Where you place `--help` on an Anthropic CLI (`ant`) command line determines what it reports. Directly after `ant`, it gives the list of resources that the CLI offers for the Claude API. Appended to any subcommand, it gives the flags that the subcommand accepts, as the second line shows for `messages create`.

```sh
ant --help
ant messages create --help
```